A planner working with a couple near retirement would like a view of how their portfolio's value might range in later years, and asks how much weight such a view can bear. The portfolio-rebalance-review skill in Anthropic's Claude for Financial Advisors plugin can offer a wealth projection as one of its three further reads, the optional analyses on the portfolio that Step 2b built. The projection comes from the analytics platform's projection read. It consists of percentile bands simulated from forward assumptions. The skill has Claude label it as a hypothetical range, never as a forecast or a plan result. If the planner accepts the offer, the projection goes into the file's Further reads section as the platform's own finding.